A fetched transcript that stops partway through, on a Claude API request with web fetch, may have been cut on purpose. The tool truncates text that exceeds a token limit set in its definition, so that large documents don't consume more tokens than intended. Input token counts won't match the limit exactly, because it is approximate and can be off by a small amount. Binary content, PDFs included, is not limited this way. The limit is the `max_content_tokens` parameter.